**Q: I'm building an app that will send patient data to Anthropic's API directly. Once the agreement is signed, can I just start sending requests?**

One more step comes after signing. To use Anthropic's first-party (1P) API with protected health information (PHI), your organization's Primary Owner needs to sign a Business Associate Agreement (BAA) and then reach out to your Anthropic contact or the Sales team to get this turned on.

Even then, the BAA doesn't extend to the whole API, because not all API features are covered. Anthropic's Implementation Guide has the full list of eligible and non-eligible features, so compare the features your app relies on against it before sending PHI.